Nothing fancier than a terminal is available to the owner of an aquarium shop, who wrote a small Go program in which Claude checks whether two fish species can share a tank. She would like each call to leave a readable record on screen.

OpenTelemetry tracing of the Anthropic Go SDK can print every span, a timed record of an operation, to the console:

```go
exporter, err := stdouttrace.New(stdouttrace.WithPrettyPrint())
if err != nil {
    panic(err)
}
provider := sdktrace.NewTracerProvider(sdktrace.WithSyncer(exporter))
defer provider.Shutdown(ctx)
otel.SetTracerProvider(provider)
otel.SetTextMapPropagator(propagation.TraceContext{})

client := anthropic.NewClient()
```

The exporter, which does the printing, is created first and its error is checked. The tracer provider wraps it, and its shutdown is deferred. Both registrations follow: the provider must be in place before the first traced call, and without the propagator the SDK sends no `traceparent` header. The client is built last.